**Decision guide: should Claude's moderation verdict include an `explanation` field?**

Anthropic's example prompts for content moderation ask Claude to answer with ONLY a JSON object, with markdown formatting and code fences ruled out. One field in that object, `explanation`, is free text describing why a message is unsafe. Whether to keep it is a trade between user feedback and output tokens.

**It is already conditional.** The binary format holds a Boolean `"violation"`, a `"categories"` list and an optional `"explanation"` that appears only when there is a violation. The risk-level format holds a numeric `"risk_level"`, `"categories"` and an optional `"explanation"` that appears only for levels above 0. Neither prompt requests an explanation for harmless content.

**Keep it** when you show people why their message was flagged, since the examples deliver that feedback through this field.

**Remove it** when you want fewer output tokens. Taking `explanation` out of the requested JSON reduces output further.

**Size the stakes first.** Anthropic's estimate covers 1 billion posts a month at 100 characters each. Those 100B characters become 28.6B input tokens at 1 token per 3.5 characters, and a 3% flag rate at 50 tokens per flagged message gives 1.5B output tokens. On Claude Haiku 5.5, input is $2,860 (28,600 million tokens, or MTok, at $0.10/MTok) and output is $750 (1,500 MTok at $0.50/MTok), totaling $3,610 USD. The saving comes out of the $750 portion. These figures derive from the batch processing prompt, and actual costs might differ.

**Code impact.** The Python risk-level example reads `assessment["risk_level"]` and `assessment["categories"]` from the parsed JSON directly but uses `assessment.get("explanation")`, so an absent explanation yields `None`.